**Tamper-evident records of MCP tool calls**

Incident review and compliance work in the Model Context Protocol (MCP) call for records that capture two things about a tool call: the authority it ran under and what it did. The records in question are tamper-evident ones. Requirements for them fall under auditability and observability, an area within the scope of the MCP Security Interest Group.